**SDK stream helpers versus a hand-written stream parser**

The SDK's stream helpers for the Claude API keep a thinking block that received no text, while a stream parser of your own can drop it. Such a block is complete, because its `signature` holds the encrypted reasoning. Serializers pose a related risk on models with preserved thinking, such as Claude Opus 5.6: one that discards unknown block types, or reorders, merges, or splits blocks, changes what came before every later block. Changed history can make later thinking invalid and fail the prefix check.